The barrier to entry for building and launching a product is much lower than people think, in the view of Pendo's Chief AI Officer. His evidence was a team of two, one member of which was also running the company as CEO, that shipped production software using the Agent SDK. That result was what persuaded Pendo that "this was real," Zain Lakhani told Anthropic. The product in question was Novus, Pendo's tool for spotting and repairing usability issues in its customers' applications.